A build tool keeps failing whenever Claude runs it for Tomasz, a firmware developer, so he has been copying the command into a second terminal and running it by hand. He has Bash sandboxing on in Claude Code, which restricts where shell commands write and which servers they contact. Allowing extra folders and hosts didn't fix it.

Claude Code lets him take that one program out of the sandbox. He adds a pattern for its command to `sandbox.excludedCommands` in `~/.claude/settings.json`, in the same shape as this Docker example:

```json
{
  "sandbox": {
    "excludedCommands": ["docker compose *"]
  }
}
```

An excluded command has no sandbox limits at all. It is handled by his permission rules and permission mode, which means it may run without any approval prompt. Tomasz therefore writes the narrowest pattern his tool allows.